"Just put everything on 2.0.0" was the instruction in a furniture-rental startup's upgrade ticket, copied from a Python team's notes. The startup's Claude code, however, lives in TypeScript, PHP, Java and C#, and those Anthropic SDKs reach Claude API version `2026-10-21` at other numbers:

| Language | Package | First version using `2026-10-21` |
|---|---|---|
| TypeScript | `@anthropic-ai/sdk` | 1.0.0 |
| PHP | `anthropic-ai/sdk` | 1.0.0 |
| Java | `com.anthropic:anthropic-java` | 3.0.0 |
| C# | `Anthropic` | 13.0.0 |

An SDK sends the API version that was current when its major version came out, so installing these releases is what makes the switch. The ticket needs one exception: a service calling a model numbered 4.6 or lower on Amazon Bedrock keeps its present SDK version, since `2026-10-21` there is limited to Claude 4.7 and later models.